The `Stop` hook in the example migrated `hooks.json` of the plugin-dev toolkit's hook migration guide (anthropics/claude-plugins-official) is a prompt hook: an LLM evaluates its instruction and no script is called. It uses the matcher `"*"` and asks whether tests were run after code changed. The Claude Code configuration reads:

```json
"Stop": [
  {
    "matcher": "*",
    "hooks": [
      {
        "type": "prompt",
        "prompt": "Verify tests were run if code was modified"
      }
    ]
  }
]
```